# Questions about keeping the prompt cache in Claude Code

**What can make a request miss the cache?**
The prompt cache lets the API reuse conversation content it already processed. In Claude Code, part or all of it can be missed after you switch models, change effort level, turn on fast mode, connect or remove an MCP server, enable or disable a plugin, deny an entire tool, compact the conversation, accumulate many images, or upgrade Claude Code.

**How long does the penalty last?**
It is a single slower, more expensive turn. After it, the new prefix (the matched start of the request) is cached. You can avoid most of these actions mid-task.

**An MCP server connected halfway through my session. Did I lose the cache?**
You didn't if tool search defers the session's MCP tools, which is the default on supported models. Claude Code uses the tool list from the first request throughout the conversation, so connections and disconnections leave cached content alone. A server that finishes connecting after the first request offers its tools as deferred definitions for Claude to load on demand.

**My stdio MCP server's process exited and tool search is off. What happens?**
The cache survives. A server that drops out with no action on your part leaves its tool definitions unchanged in the next request.

**My team uses Amazon Bedrock. Can we change effort level and keep the cache?**
On Fable 5.1 and later, Opus 5.5 and later, Sonnet 5.5 and later, and Haiku 5.5, keeping it requires Claude Code v2.1.347 or later. The same minimum version applies on Google Cloud's Agent Platform and a Claude apps gateway. With `CLAUDE_CODE_DISABLE_EXPERIMENTAL_BETAS` set, or under an organization's HIPAA configuration, the next request has no cache hits.